**Why does `/usage` show an "as of" note?**

*I ran `/usage` in Claude Code and the bars had an "as of" note next to them. Are these numbers live?*

They are your last-known numbers, not a fresh reading. Claude Code 2.1.208 (July 14, 2026) changed what `/usage` does when the usage endpoint is rate-limited. Earlier versions showed an error screen in that situation. From 2.1.208, the command showed your last-known usage bars and marked them with an "as of" note. When you see the note, the endpoint was rate-limited at the time you ran the command, so read the bars as earlier figures that may not include your most recent activity.